**Q: Zoom Meeting SDK on Unreal: how to track what works with what?**

Keep a version matrix. That is the recommendation of the Unreal Meeting SDK versioning reference in the partner-built Zoom plugin for Claude, found in the anthropics/knowledge-work-plugins repository. The matrix has three dimensions: Unreal Engine version x wrapper version x Meeting SDK behavior. The wrapper is the Unreal package of the Zoom Meeting SDK. In practice, the matrix records how the Meeting SDK behaves for a given pairing of engine version and wrapper version. The pairing that the reference itself observed locally, package `v6.1.5.43366` with Unreal Engine `v5.4.3`, shows the kind of values that fill the first two dimensions.